**How to upgrade a model without leaving the Resumable Messages list**

A newer model version isn't always listed for Resumable Messages on the cloud platform you already use. Resumable Messages (beta, Messages API) let a long response pause and continue in a later request with a resumption token. Check the target version before you change it.

1. **Note your starting point.** Claude Opus 5.5, Claude Opus 5, Claude Opus 4.8, Claude Sonnet 5.5, Claude Sonnet 5 and Claude Haiku 5.5 are listed on all four of Amazon Bedrock, Amazon Bedrock (bedrock-runtime), Claude Platform on AWS and Microsoft Foundry (hosted on Azure). A move among these six keeps you on the list everywhere.
2. **Moving from Claude Sonnet 5.5 to Claude Sonnet 5.6?** You remain listed on Claude Platform on AWS and on Azure-hosted Foundry. Neither Bedrock offering includes Claude Sonnet 5.6.
3. **Moving from Claude Opus 5.5 to Claude Opus 5.6?** Of the four platforms, just Claude Platform on AWS lists it. Both Bedrock offerings and Azure-hosted Foundry end at Claude Opus 5.5.
4. **Moving from Claude Fable 5.1 to Claude Fable 5.2?** Claude Platform on AWS and bedrock-runtime list the newer version. Amazon Bedrock goes no further than Claude Fable 5.1.
5. **Recheck the Bedrock conditions if the upgrade changes your platform.** A team that switches to bedrock-runtime to get Claude Fable 5.2 has to call InvokeModel, as Converse doesn't support the beta. AWS GovCloud is excluded on both Bedrock offerings, whichever model you pick.

When the target version is missing from your platform's list, either stay on the listed version or move to a platform that names the new one.